Mateo's data team keeps its buckets on Google Cloud. He is building a lookup that shows, for each bucket connected to Anthropic, which project holds it and where it is located.

The `anthropic_beta_external_storages` data source in the Anthropic Terraform provider (public beta) returns these details in the `provider_config.gcp` block of each External Storage item. It holds three read-only strings. `bucket_name` is the bucket's name, given without `gs://`. `project_number` is the number of the Google Cloud project that holds the bucket. `region` is the bucket's Google Cloud region.

For an item `s` describing a Google Cloud bucket, the paths are:

```hcl
s.provider_config.gcp.bucket_name
s.provider_config.gcp.project_number
s.provider_config.gcp.region
```

Mateo matches projects by number, since that is what the block supplies, and he notes that `project_number` has the String type in Terraform.